An event planner spends much of her morning pasting meeting times and team messages into Claude Cowork so that Claude has what it needs. Anthropic's recommendation is to connect Claude to her tools, beginning with the ones she uses daily, like email, calendar, documents or her team's chat. Each connection widens what Claude can do without her copying things in.

She also wonders whether she will have to tell Claude where to look every time. In its July 16, 2026 article, Anthropic says Claude Fable 5 is good at deciding when a tool is worth using. With her tools connected, it notices when the answer is in her calendar or a chat thread and goes to get it, instead of waiting to be pointed there.